Metadata only is what current versions of Claude Desktop send in Cowork's OpenTelemetry events when neither content capture setting is configured. Content capture is how an organization adds content, such as prompt text or tool arguments, to those events. Metadata is not free of user-specific detail, however: it still includes `workspace.host_paths`, the paths of the folders a user connects to a task. Cowork monitoring is available on Team and Enterprise plans.